A backend developer builds a weekly digest of Cowork settings changes for his IT team. His code treats anything empty or missing as "off," so the digest announces that content is no longer captured nearly every time someone edits the monitoring export.

The digest reads `org_cowork_otlp_settings_updated` from the Claude Compliance API, the activity for updates to Cowork's OpenTelemetry export settings. `previous_otlp_content_capture` and `new_otlp_content_capture` give the organization's content-capture settings before and after the change, each as a sorted list of category names. An empty list and null mean different things:

```json
{ "new_otlp_content_capture": [] }
```

The empty list means content capture is explicitly turned off.

```json
{ "new_otlp_content_capture": null }
```

Null means the settings are not set or were not modified by this update. The digest should report "turned off" only for the empty list.